**Q: Before I ask our team to try the Arca plugin for Claude, I assume I'll have to register with Arca and paste in an API key, like most data services?**

No. According to its Claude marketplace listing, Arca FDA, Trials & PubMed, which also goes by Arca Life Sciences, is free and requires neither an Arca account nor an API key. What it searches is public material: regulatory, clinical and scientific records, returned with citations to the original sources. The listing makes the point twice, once in its summary ("No account needed") and again in the longer description ("Free, with no Arca account or API key").